The alts-brief skill, from Anthropic's Claude for Financial Advisors plugin, favors allocation or exposure percentages that the connected platform computes itself over adding an alternatives NAV (net asset value) to a liquid balance by hand. Its reasoning is that the two may be valued as of different dates, and a platform-computed percentage is the defensible number. When figures must be combined, either an alts NAV onto a liquid balance or one fund's NAV onto another's for an alts total, the brief names the values and as-of dates used and presents the result as approximate.